Image thumbnails load slowly on a craft marketplace, and the lead developer hands the resizing code to an agent on Claude Sonnet 5.6 that has tools for editing files. Her prompt:

```text
Can you suggest some changes to improve this function?
```

Back comes a review with advice, and the function is the same as before. Claude's latest models, including Claude Sonnet 5.6, follow instructions precisely, and this sentence asks for suggestions. To have the code modified, the request should be a command:

```text
Change this function to improve its performance.
```

With that wording Claude makes the changes. The same pattern applies when the work is already decided. After the team agrees on a set of login fixes, she lists them and writes:

```text
Make these edits to the authentication flow.
```